**Q: Our ticket-triage job processes a huge volume of long threads. I assumed the Haiku line meant giving up big context and thinking. Is that true of the newest one?**

It isn't true of Claude Haiku 5.5. Anthropic released it on October 7, 2026 as its most capable model tuned for high-volume and latency-sensitive work, which describes a triage pipeline well. It launched with a 1M token context window and 128k max output tokens, and it paired adaptive thinking with the effort parameter. The model ID is `claude-haiku-5-5`. If your job currently runs on Claude Haiku 4.5, review the code before switching, because requests written for that model can break on Claude Haiku 5.5.